**Requests succeed but the rate-limit headers are missing**

Suppose developers with spend caps keep getting responses through a Claude apps gateway, yet those responses carry no `anthropic-ratelimit-unified-*` headers and the gateway's logs contain warnings. This pattern matches a Postgres problem. The gateway gives its spend query two seconds, and when the database can't be reached or doesn't answer in that time, the default is to let the inference request through instead of rejecting it. This default mode is called failing open.